Quiz questions for a trivia app are written by Claude in bulk, and a shared Go helper builds the conversation for each request as a `[]anthropic.MessageParam`. When a developer moves one job to the beta path and plugs in the same helper, the slice no longer matches the field's type.

The mismatch comes from how the Claude Go SDK types beta batches on the Message Batches API. On `client.Messages.Batches`, each request's `Params` is a `MessageBatchNewParamsRequestParams`, and its `Messages` hold `MessageParam` values. On `client.Beta.Messages.Batches`, the twin type is `BetaMessageBatchNewParamsRequestParams`, whose `Messages` are `BetaMessageParam` values instead. Renaming the outer batch types is therefore only part of the port: the messages inside each request change type as well. The fix is a second helper that produces `BetaMessageParam` values for the beta job, while the original keeps serving non-beta batches.